**Which MCP version is current?**

*My notes say the latest Model Context Protocol version is `2025-11-25`. Still right?*

No, your notes are out of date. The current Model Context Protocol (MCP) version is `2026-07-28`. Being marked Current means that this revision is ready for use and may still receive backwards compatible changes, which do not alter the version string. The `2025-11-25` revision you noted belongs to the earlier, handshake-based revisions. In `2026-07-28`, each request declares its own protocol version through the `io.modelcontextprotocol/protocolVersion` key in its `_meta` field. MCP clients and servers may support several protocol versions at once, so adopting `2026-07-28` doesn't by itself rule out supporting another one too.